# Briefing: Reporting and Advisory Work with Intuit Accountant Suite

**Subject.** Intuit Accountant Suite is a connector for Claude that puts an accounting firm's client books and firm permissions inside a Claude conversation.

**The listing's claim.** The connector's marketplace listing says a firm "gets routine work done faster and has more capacity for advisory," and it invites firms to "Get to the advisory work sooner." These are the listing's own statements of benefit.

**Advisory questions.** An accountant can ask Claude what is driving a client's cash or what is driving its margins. The answer comes from that client's books.

**Reports on request.** Users phrase report requests in plain language. The reports named are the profit and loss, balance sheet, cash flow, trial balance, general ledger, and A/R and A/P aging report, where A/R stands for accounts receivable and A/P for accounts payable. Beyond those, sales can be broken down by customer or by product, and users can create custom reports. An accountant looking into a client's margins, for instance, could request the profit and loss and then a breakdown of sales by product.

**Status and audience.** The listing refers to a beta and says that features built explicitly for accountants will be rolling out across it. Being built for accountants is what sets this connector apart from the Intuit QuickBooks connector, which is the one that people running a small business are told to use instead.